The post-restore check in self-hosted Claude Managed Agents is to start a session and ask the agent to run a command. A command that runs clears you to start your clients again. If it doesn't run, the clients stay stopped while you troubleshoot the deployment. Two follow-up items come after the check: find out when it's safe to turn idle cleanup back on, and, if you paused scheduled deployments, ask their creators to unpause the ones that they still want.